An inventory of Claude usage at an event-catering platform lists more than the menu-suggestion service on the Claude Messages API. Planners hold claude.ai Enterprise seats, one team uses Cowork, another uses Claude in Chrome, and a contractor has a personal Max plan. The developer maintaining the audit dashboard expects all of it in the feed of Anthropic staff views.

Access Transparency, which writes `anthropic_access` activities for eligible customers, covers prompts and responses from the Messages API and Claude Code sessions, subject to its eligibility lists. It does not cover Claude for Enterprise and Claude Apps: claude.ai Enterprise seats, Claude for Work, Cowork and Claude in Chrome. The consumer Free, Pro, Max and Ultra plans are excluded too.

The dashboard should mark those four inventory entries as producing no Access Transparency records.